To sign a Claude account out everywhere, start in a web browser, because the iOS and Android apps can't currently do it. The steps are:

1. Visit claude.ai and sign in.
2. Open the menu by clicking your initials at the lower left.
3. Choose "Settings".
4. Go to the "Account" section.
5. Click the button labeled "Log Out".
6. Confirm when Claude asks.

This procedure is how you log out of all active sessions.